A sales director is about to email a prospect that the confidentiality agreement will be signed today when the triage comes back telling her to stop. The RED output of the nda-review skill in Anthropic's commercial-legal plugin (claude-for-legal repository) is headed "RED — do not submit, talk to legal first". For each critical issue it gives an exact quote from the NDA, the specific risk and the playbook position violated, legal risk and business friction ratings, and a recommended response: use our paper instead, push back with specific language, or walk.

Her next step is to send the triage to the GC (general counsel) or the escalation person named in the plugin config. The NDA must not go to the CLM or approvals workflow, and the output says: "Do not tell the counterparty we'll sign."